**Q: Our Ruby services send outbound traffic through a proxy. When did Anthropic's SDK get a setting for that?**

The `proxy` client option arrived in Anthropic Ruby SDK 1.71.0 (2026-09-15). The cloud clients began accepting `proxy` later, in version 2.23.0 (2026-12-18).

Release 1.71.0 also added `url_sources` to the web fetch tool and a `workspace_id` parameter to the user profiles methods. Two of its additions were marked beta: the compaction parameter together with signed compaction blocks, and `thinking_mismatch_allowed` entries in `input_transformations`. The `proxy` option, `url_sources` and the `workspace_id` parameter carried no beta label in that release.